**Can my framework affect whether Claude's output is watermarked?**

*My code never touches sampling options. I call Claude Opus 4.5 through a wrapper framework, though. Can I assume Anthropic's text watermark is there?*

Check first. A framework or client library might set `temperature`, `top_p`, or `top_k` on your behalf. On Claude Opus 4.5, a non-default value for any of them means the generated text might not carry the watermark. This also applies to Claude Opus 4.6, Claude Sonnet 4.6, Claude Sonnet 4.5, Claude Haiku 4.5, and Claude Opus 3 (model access on request).

If you need the watermark, look in two places: the library's settings and the request body that it sends. Remove whichever of the three parameters the library sets.